**The 20-value limit on tag filters**

The tag filter limit in the Usage and Cost Analytics API is 20 tag values in total per request. It applies to reports by project and project tag, a beta feature of Claude Platform. A request that filters by more than 20 values returns a `400` error, while one with exactly 20 stays within the limit. The fix is to send fewer values in each request.